**I'm new to Claude for Financial Advisors. Could the /pre-meeting skill queue up a trade or email the client on my behalf?**

Neither is within its scope. The /pre-meeting skill in this Anthropic plugin builds a client review prep document, and it never places, stages or confirms a trade. It also sends nothing to the client: the doc is written for you, and whether to share it is your call, made through your normal workflow. A third limit concerns numbers. The skill does not invent plan probabilities or performance figures.